**An installer Claude requested stopped at a yes/no confirmation and never came back. How do I let Claude type the answer?**

That isn't possible, because the session behind Claude's bash tool is non-interactive. It can't run any command that waits for input on stdin, and a confirmation prompt belongs to that group along with password prompts, `vim` and `less`. The session is also command-line only, so a graphical installer or any other GUI application is ruled out as well.

A command that waits for input blocks the session forever, so give every command a deadline. When it passes, stop the shell and everything the command started, restart the session, and return a message such as `Error: command did not finish within 30 seconds` as the `tool_result` content with `is_error` set to `true`.